Imagine a tool handler that acts only when a string argument from the model equals an expected word character for character. After an upgrade from Claude Haiku 3 or Claude Haiku 3.5 to Claude Haiku 5.5, that check may be too strict, because a line break at the end would make the two strings differ. Messages API code that compares tool call string parameters this way should allow for trailing newlines.